A developer may add a `modelOverrides` entry to user or project settings, pass the Anthropic model ID with `--model`, and find that Claude Code disregards the mapping. On v2.1.200 or later, that happens when the organization's managed settings contain a model allowlist. For IDs supplied by `--model`, `ANTHROPIC_MODEL`, or `ANTHROPIC_DEFAULT_*_MODEL`, Claude Code then uses managed overrides alone, and no override from any settings source resolves an ID the list excludes. The allowlist that triggers this is a managed `availableModels`.